**We work a lot of trade shows and collect names at the booth. Am I right that Pocket Capture is for that kind of in-person lead gathering, and what does Claude have to do with it?**

Yes, that is its territory. Pocket Capture deals with field lead capture, meaning leads gathered through QR codes, links and forms at events, booths and sites. The Mojo — Pocket Capture connector in the Claude marketplace takes that capture operation and makes it something you can ask about. After connecting it, you put questions to Claude in plain language about your own captured leads and setup.